**Q: I keep hearing about the Claude Marketplace. What is it actually for?**

The Claude Marketplace, at claude.com/marketplace, is organized around three things a team can do with Claude. The first is to add plugins, which connect a team's apps, data and tools to Claude. The second is to buy agents and products, meaning Claude-powered software from Anthropic's partners. The third is to scale with service partners, the certified experts who help an organization implement and scale Claude. The marketplace's headline uses the verbs add, buy and scale, and pairs them with browsing plugins, exploring agents and products, and finding service partners.